**Q: What is n8n, and how widely used is it?**

n8n is a medium-sized software company in the EMEA region that builds on the Claude Platform. Its platform lets technical teams build, orchestrate and deploy reliable AI workflows and agents, pairing the speed of a visual builder with the flexibility of custom code. According to the Claude customer case study on n8n, the platform had earned more than 170,000 GitHub stars, which put it in the top 50 projects of all time. The case study describes n8n's customers as ranging from solo founders to Fortune 100 companies.